**Q: Okay, the Claude for Financial Services plugins are installed. Where does everything show up, and do I have to call the skills somehow?**

After installation, the three parts of Claude for Financial Services (`anthropics/financial-services`) surface in different ways. The agents appear in Claude Cowork dispatch. The skills need no call from you, because they fire automatically when they are relevant. The slash commands are the part you trigger explicitly, and they are available in your session. Examples named in the README include `/comps`, `/dcf`, `/earnings` and `/ic-memo`.